**The domain is added, and the page is still blocked**

Rafael, a platform administrator, hears from a research team that Claude can't open a standards body's web page in their Slack channel. The error reads "blocked by the network egress proxy". He adds the host as a domain for the channel, considers a connector next, and sees the same message on retry.

When a Claude Tag session runs in an Anthropic-hosted environment, that exact message comes from Claude's built-in fetch tool, which retrieves pages. Neither a domain entry nor a connector clears it, so Rafael's change couldn't have helped.

What works is giving the channel an environment that allows the host. An environment is what a channel's sessions run on, and it has its own network access setting. After the change, Rafael repeats the request in a new thread. If the fix worked, the fetch that failed succeeds there.